# What an MCP Registry listing proves about a remote server

A listing for a remote Model Context Protocol (MCP) server in the MCP Registry, which is currently in preview, contains two identifiers that are easy to confuse. One is the server `name`, such as `com.example/weather`, whose first part is a namespace. The other is the remote URL at which the server answers. At publish time the Registry uses the publisher's authentication method to confirm control of the namespace. Control of the remote URL is never verified, whichever authentication method is used.

Two cases show the boundary. A server published as `io.github.my-username/weather` through GitHub authentication demonstrates control of the GitHub account `my-username` and says nothing about the domain that serves the URL. A server published as `com.example/weather` through DNS authentication or HTTP authentication demonstrates control of `example.com`, yet the Registry makes no check that the remote URL is located on `example.com`.

URLs are also not exclusive. Several server names can point to one remote URL, because a listing does not reserve its URL and another publisher can list the same address under a namespace of their own. Each listing stays with its publisher: a shared URL gives no one permission to publish, edit or change the status of somebody else's listing.

For software that consumes Registry data, the identity of a record is its server name together with its version. A lookup by URL can return several server names, and each has separate metadata, headers and template variables. Those configurations should be kept apart rather than merged, and a shared URL should not be read as evidence of ownership or endorsement.